Request-based uptime on the Claude status page, which is uptime computed from the share of requests that succeed, is broken out rather than given as one number. As Anthropic announced on December 11, 2026, the page reports a separate figure for each Claude API model class, another for claude.ai, and another for Claude Code. Opus-class and Fable-class are examples of the model classes that the page lists.